# Comparison: number output in two TypeScript ports of toml 0.10.2

Three number-related rows in the run1-toml difference report (Anthropic's code-migration-kit-with-claude-code repository) ended in three different verdicts. Translation A followed the migration rulebook, whose section S2 maps Python int and float to `number`. Translation B was a scratch baseline. Parity means matching the output of the Python `encoder.py`.

| Input | Python | A (rulebook) | B (scratch) | Verdict |
|---|---|---|---|---|
| Infinity | `inf` | `"Infinity"` | `inf` | native right |
| `2**53` | `9007199254740992` | `9007199254740992` | `9007199254740992.0` | rulebook right |
| `5.0` | `5.0` | `5` | `5` | both defensible |

**Infinity and nan.** A's `_dump_float(Infinity)` result is invalid TOML and breaks parity, and A deferred the problem with a `TODO(port)` marker. B's `formatFloat` emitted `nan` / `inf` / `-inf`, byte-identical to Python's `str(float)`. S2 was silent on float formatting, meaning `str(float)` versus `String(number)`. The report called this a closed-form mapping the rulebook should have carried, and raised Amendment 3.

**Integers beyond 2^53.** S2 had an explicit row for this case: integers beyond MAX_SAFE_INTEGER get a TODO marker and are translated as number. A dispatched on `Number.isInteger` and matched Python. B gated on `Number.isSafeInteger`, so `formatFloat` forced a `.0` and silently turned a TOML integer into a TOML float. B also added `bigint` support, which the report regarded as harmless scope creep.

**Integral floats.** Both ports lost the `.0`, a loss the report described as inherent to the JavaScript number model. Only A flagged the divergence. Amendment 4 followed from the report's recommendation that the rulebook declare the loss accepted, so that the parity harness can normalize it.